**Q: Surely a new cloud environment is locked down unless I open it up? I'd rather not repeat network config everywhere.**

You can't count on that. In Claude Managed Agents (beta), an environment create request without `networking` (C#, Go: `Networking`) might get `unrestricted`. Send the setting in every create request, with type `limited` and an `allowed_hosts` list (Java, PHP: `allowedHosts`; C#, Go: `AllowedHosts`) holding only the hosts the agent needs. In Python:

```python
environment = client.beta.environments.create(
    name="support-agent",
    config={
        "type": "cloud",
        "networking": {
            "type": "limited",
            "allowed_hosts": ["help.example.com"],
        },
    },
)
```

This environment allows a single host, the help center. On Amazon Bedrock, some security settings are unavailable or have other defaults, so check the differences there first.